**The managed agent build flow**

The flow for building a managed agent on Claude Platform has five moves: create an agent (model, system prompt and toolset), create an environment (where it runs), create a session (a single run), send events in, and stream events out. Events are the messages that pass between the app and the session. The app never runs a while loop of its own. The loop, the sandbox and the resumability are all delegated to Anthropic, and the app consumes the event stream as it arrives.